# How to add compaction to a Claude chat loop in TypeScript

Compaction is a beta feature of the Claude API for long conversations. When input tokens reach the compaction trigger (150K by default), earlier context is summarized automatically on the server. It works on Fable / Mythos 5/5.1/5.2, Opus 4.6+ and Sonnet 4.6+. These steps use `@anthropic-ai/sdk`.

1. Declare the history with the beta type, `Anthropic.Beta.BetaMessageParam[]`.
2. Push each new user message onto it.
3. Call `client.beta.messages.create`, passing `betas: ["compact-2026-01-12"]` and a `context_management` edit of type `compact_20260112`.
4. Push the entire `response.content` as the assistant turn. The API returns a `compaction` block that has to go back on later requests, and storing only the text would drop it.
5. Find the text block to get the string shown to the user.

```typescript
import Anthropic from "@anthropic-ai/sdk";

const client = new Anthropic();
const messages: Anthropic.Beta.BetaMessageParam[] = [];

async function chat(userMessage: string): Promise<string> {
  messages.push({ role: "user", content: userMessage });

  const response = await client.beta.messages.create({
    betas: ["compact-2026-01-12"],
    model: "claude-opus-5-6",
    max_tokens: 16000,
    messages,
    context_management: {
      edits: [{ type: "compact_20260112" }],
    },
  });

  messages.push({ role: "assistant", content: response.content });

  const textBlock = response.content.find(
    (b): b is Anthropic.Beta.BetaTextBlock => b.type === "text",
  );
  return textBlock?.text ?? "";
}

console.log(await chat("Help me build a Python web scraper"));
console.log(await chat("Add support for JavaScript-rendered pages"));
```

No separate call starts the summarization. The same `chat` function runs on every turn, and compaction triggers by itself when the context grows large enough. If a response contains no text block, the function returns an empty string.